**Download errors that start with `cmek_key_`**

Error handling for `GET /v1/files/{file_id}/content`, the Download File endpoint of the Claude API's beta Files API, should expect two HTTP 400 errors whose codes share the prefix `cmek_key_`. Their status is identical, so the status cannot separate them; the field `error.details.error_code` in the response body does. One ends in `disabled` and the other in `network_blocked`, giving the full names `cmek_key_disabled` and `cmek_key_network_blocked`.